A data engineer named Ifeoma works at a company that caps how much each developer can spend on coding assistance. Halfway through the month she wants to know where she stands against the cap.

Her company routes Claude Code through a Claude apps gateway with spend limits, and Claude Code 2.1.251 added two displays for developers in that position. The first is a Spend limit bar in the output of the slash command:

```
/usage
```

The second is a status line field named `rate_limits.spend_limit`, so the spend limit can also be used in her status line.

Both additions are for developers behind a Claude apps gateway with spend limits. Ifeoma can run `/usage` when she wants a quick check, or read `rate_limits.spend_limit` if she maintains her own status line.